# The life of a nightly sync deployment on Claude Managed Agents

This timeline follows an example agent through the steps in the CMA API reference of Anthropic's launch-your-agent skill.

**Planning.** The job is a nightly sync, so it repeats on a clock and suits a scheduled deployment, as a weekly digest or a market-hours poll would. Had it been on-demand or event-driven, the skill would have closed with a launch script or webhook trigger.

**Writing the kickoff.** The first draft names a calendar date. Because a deployment replays its `initial_events` word for word on every run, the date is replaced with relative wording such as "today".

**Testing.** After the deployment is created, a manual run starts a session at once. Here `$BASE` is `https://api.anthropic.com/v1` and `H` is the array of API headers. The `-X POST` is required, since a bodyless curl sends GET and receives a 405.

```bash
curl -X POST -d '{}' "$BASE/deployments/$DEPLOYMENT_ID/run?beta=true" "${H[@]}"
```

**Reviewing the output.** Once the session is `idle`, its files are listed with `GET /v1/files?scope_id=$SESSION_ID` and fetched with `GET /v1/files/$FILE_ID/content`, or with the `ant` CLI:

```bash
ant beta:files list --scope-id "$SESSION_ID" --beta managed-agents-2026-04-01
ant files download --file-id "$FILE_ID" --output output.md
```

**Running.** Scheduled runs accumulate, and their history is read from `GET /v1/deployment_runs?deployment_id=...&has_error=true`.

**Pausing and retiring.** One endpoint pattern covers the later stages: `POST /v1/deployments/$DEPLOYMENT_ID/{pause|unpause|archive}?beta=true`. The deployment is paused for a break, unpaused afterward, and archived when the sync is no longer needed.